A developer building a travel itinerary planner saves each chat to a database. After moving some traffic to a second, unrelated account, she resumes old chats there. Every request succeeds, so she wonders whether the model still has the reasoning behind the routes it chose earlier.

It doesn't. Thinking blocks, the content blocks that carry the model's reasoning, are tied to an account on Claude Haiku 5.5. They work only in the account that produced them or in an account linked to that one. When any other account sends such a block through the Messages API, the API drops it before the model receives it. The request then succeeds without that reasoning, which explains why she sees no error. To preserve the reasoning, she sends each saved chat through its original account or a linked one.